**Fifteen advisors, none of them version 4.6**

Fifteen models can give guidance to two particular executors through the Claude API's beta advisor tool, in which the executor is the request's top-level `model` and the advisor is named in the tool definition:

- Mythos and Fable: `claude-mythos-5-2`, `claude-mythos-5-1`, `claude-mythos-5`, `claude-fable-5-2`, `claude-fable-5-1`, `claude-fable-5`
- Opus: `claude-opus-5-6`, `claude-opus-5-5`, `claude-opus-5`, `claude-opus-4-8`, `claude-opus-4-7`
- Sonnet and Haiku: `claude-sonnet-5-6`, `claude-sonnet-5-5`, `claude-sonnet-5`, `claude-haiku-5-5`

`claude-opus-4-6` and `claude-sonnet-4-6` are missing because they are invalid here and cause a 400. This list applies to `claude-sonnet-5` and `claude-haiku-5-5`.